**Q: Is the Claude Cookbook's summarization guide just a collection of prompts? I already know how to type "summarize this."**

It goes well beyond prompts. "Summarization with Claude," published in the Claude Cookbook on August 7, 2024, covers these areas:

- crafting effective prompts for summarization
- extracting specific metadata from documents
- handling documents longer than typical token limits
- evaluating summary quality with automated methods, such as ROUGE scores (a traditional empirical way of scoring summaries) and Promptfoo custom methods
- iteratively improving summarization performance

It closes with general tips on optimizing summarization workflows. If your trouble is a document too long for the model's token limit, or not knowing whether one summary is better than another, the guide addresses both, using Python code and legal documents as its focus.